**FAQ: the token numbers that matter for threshold compaction**

*What does the threshold refer to, and where is it set?*
Threshold compaction, a beta feature of the Messages API enabled with the `compact-2026-01-12` header on supported models such as `claude-opus-5-6`, summarizes older context once input tokens reach a threshold. That number lives in the `trigger` field of the `compact_20260112` edit. Writing `"trigger": {"type": "input_tokens", "value": 100000}` makes compaction start at 100,000 input tokens; without a trigger, it starts at 150,000.

*Does `max_tokens` only limit Claude's reply?*
No. The same value also caps how long the summary can be, so a small setting leaves little room for it. Anthropic's examples set `max_tokens=16000` to accommodate a long summary.

*Can a token count set off a compaction?*
It cannot. `/v1/messages/count_tokens` takes `compaction` blocks (the summaries that earlier compactions returned) into account when they are already in the prompt, but it never creates a new one. Its job here is to report the effective size of a conversation after previous compactions.

*How is that count requested in Python?*
Pass the same beta header and edit type that the chat requests use:

```python
client = anthropic.Anthropic()
messages = [{"role": "user", "content": "Plan a database migration"}]

counted = client.beta.messages.count_tokens(
    betas=["compact-2026-01-12"],
    model="claude-opus-5-6",
    messages=messages,
    context_management={"edits": [{"type": "compact_20260112"}]},
)
print(counted.input_tokens)
print(counted.context_management.original_input_tokens)
```

*Which of the two numbers is which?*
`input_tokens` is the current count, with existing `compaction` blocks applied. The original count is reported separately in `context_management.original_input_tokens`.